**So the breakdown chain won't close or update our work orders by itself?**

Right. The diagnosis from the breakdown-to-next-report skill in the Claude for Manufacturing plugin is advisory throughout, and nothing in the skill writes to a system. What it produces is a draft that the technician applies, never an automatic ticket update. The skill gives a specific reason: the write scope of a CMMS (maintenance management system) connector for closing or updating work orders is unconfirmed, and in the case of Limble, the plugin's worked example, it is not public.